Halfway through a streamed trip itinerary, a travel-planning app's Rust backend hits an error and the traveler is left with two days of a five-day plan. The developer had assumed the request would be tried again automatically and wrote no recovery code. The Claude API Rust SDK does not retry a stream after it has started. Any recovery from that point is the application's own work, so the read loop should handle the error case deliberately:

```rust
let mut stream = client.messages().create_stream(params).accumulate().await?;
while let Some(event) = stream.try_next().await? {
    if let Some(text) = event.text_delta() {
        print!("{text}");
    }
}
```

As written, the `?` after `try_next().await` passes a failure to the calling function. That caller chooses the response, for instance telling the traveler the plan is incomplete or opening a new request with `create_stream`.